**Q: How were people getting Claude 3-era models to show their reasoning using XML tags?**

They combined XML tags such as `<thinking>` and `<answer>` with chain of thought prompting, where Claude explains its step-by-step thinking. A reference answer in the evaluation set of the July 2024 Claude Cookbook "Retrieval augmented generation" guide, written for Claude 3-era models, gives this example prompt:

```
Before answering, explain your reasoning step-by-step in <thinking> tags
```

The important part is using the tags to ask explicitly for the reasoning. In the guide's recorded run, the judge, Claude 3.5 Sonnet, failed an answer that described XML tags only as a way to structure and break down tasks, without mentioning `<thinking>` tags for showing reasoning.